The aia-generation skill in Anthropic's ai-governance-legal plugin (claude-for-legal repository) requires Claude to tag every citation in an AI impact assessment with where it came from. That covers regulatory text, delegated acts, guidance and standards. Citations that Claude draws from model knowledge, rather than from a research tool, do not get one blanket "verify" tag. Each is placed in one of three tiers: `[settled]`, `[verify]` or `[verify-pinpoint]`.